**Same IAM principal, same workspace. SigV4-signed calls to Claude Platform on AWS work, and now I want to try an API key. Does the policy shrink, grow or stay put?**

It grows by one action. API key authentication on Claude Platform on AWS requires everything that SigV4 signing requires: `aws-external-anthropic:CreateInference` on the workspace, plus the two STS actions `sts:GetWebIdentityToken` and `sts:TagGetWebIdentityToken`. On top of those, the principal needs `aws-external-anthropic:CallWithBearerToken`.

Since your signed requests already succeed, that last action is the one to add. Grant it to the principals that should be allowed to use API key authentication. Nothing can be removed from the policy because a key is in use.